**Decision guide: the three approvals in `restock`**

`restock`, a skill in Anthropic's Small Business plugin, computes sales velocity and conservative stockout dates, sizes a reorder, drafts the purchase order (PO) and vendor email, and stages an entry that the bill can later be matched against. The owner makes three decisions along the way, each at a gate, a point where the skill waits for approval.

**Decision 1: Is this the right buy list?** Before any drafting, the skill has Claude show the total dollars and the number of items about to stock out. Each line gives velocity, days of cover, lead time, quantity and cost. The choices are to approve the list, trim it, or change quantities. A yes here settles only what to order.

**Decision 2: Should the PO and email go out?** The `inventory-planner` skill drafts one PO per vendor and an email in the owner's voice. The vendor, line items and total are stated first, and both documents then wait for an explicit yes that is separate from the first approval. The skill's reason is that sending the PO commits the money and spends the vendor relationship. No PO is sent and no vendor is emailed without approval.

**Decision 3: Is the coding right?** This gate belongs to the `ap-processor` skill and holds inside `restock`. Nothing is written to the ledger until the owner says yes, and nothing lands as a bill or a payment. When a code is uncertain on a new vendor, `ap-processor` asks rather than guessing.

None of the three approvals pays anyone. No money moves in `restock` at all, and paying for what arrives is the job of `/pay-the-bills`.